# Worked example: getting a resumed session back into its worktree

Priya started a Claude Code session with `claude --worktree feature-auth`, which created a git worktree (a separate working directory with its own branch) under `.claude/worktrees/feature-auth/`. The next day she tries to resume the session, and the ending of the message she gets decides her next move.

**Case 1: she launched from inside the worktree.** Her terminal was still in `.claude/worktrees/feature-auth/`, and the message says `Run the resume from the project checkout`. The variant `launch from the parent checkout` means the same thing. She changes to the main checkout and launches Claude Code from there. Nothing is wrong with the worktree, so she doesn't recreate it.

**Case 2: the message says `it cannot be resumed or re-entered`.** From the place she launched, nothing in this session vouches for the worktree. The general fix is to recreate it, with the directory and its work staying on disk for manual recovery. Her worktree has a parent checkout, which gives her a second route: resuming from that parent checkout also works.

**Case 3: the message says `its recorded path`.** Priya checks whether she can open each folder on that path. If one is closed to her, she restores her access to it. If access isn't the issue, she recreates the worktree at a local path, since Claude Code doesn't resume into a worktree at a network path.

In the cases that end in recreation, she deals with her uncommitted edits first. Claude Code doesn't remove a directory it refused, because the directory may hold work, so she salvages the changes she needs from the old directory before making the new worktree.